Content blocks, or blocks for short, are the parts that make up a Messages API response from Claude. Each stretch of Claude's text gets one block, and each tool call gets one block of its own. The block for a tool call has the type `tool_use`. In a streamed response, such a block first appears in this shape:

```json
{"type": "tool_use", "id": "toolu_01",
 "name": "lookup_project_status", "input": {}}
```